**I can research and build fast now, but CRM updates and weekly reports eat my week. Does Anthropic's founder's playbook cover that kind of work?**

It covers it under workflow automation, which "The founder's playbook: Building an AI-native startup" calls an "on-demand, automated ops team." Anthropic notes that in a lean startup this load falls mainly on the founder: scheduling, updating the CRM, pulling weekly reports, keeping documentation current, publishing content and tracking compliance requirements. The playbook describes it as a significant tax on time and attention that AI tools can offload, because recurring tasks can be configured to happen automatically. Its examples are a CRM that updates when a deal moves, a weekly report that compiles itself, and product documentation updated in sync with product changes.